A logistics company is building an agent that reworks route-planning scripts. The scripts and their data sit on the company's own machines, and the team would rather have the agent's shell commands run there than copy everything elsewhere. They still don't want to write the loop that calls the model and decides the next step.

Claude Managed Agents covers this split with a self-hosted sandbox. An environment whose `config.type` is `"self_hosted"` leaves the agent loop on Anthropic's orchestration layer and moves tool execution to infrastructure the team controls. Bash, file operations and code all run in their container, so filesystem contents and the sandbox's network egress stay in their environment. Tool inputs and outputs are still sent to Anthropic so that the model can see results. The alternative is `config.type: "cloud"`, in which Anthropic runs the container.